Anthropic's on-demand webinar "Maximizing Value from Claude Code" opens with a claim about cost: "The same completed task can cost two very different amounts depending on how you are using Claude Code." In the webinar's account, the finished task stays the same while the way of working changes what it costs. The session goes on to examine token prices, token counts, and the habits and settings behind that difference.